**Safer to migrate in stages?**

*My instinct with Claude Managed Agents is to change the model first, watch it, then ship the rewritten system prompt and the new advisor later.*

Send everything in one update. In Claude Managed Agents (beta), pass `model` as an object holding the new model's ID and every setting you chose, such as `effort` or `inference_geo`, and include the prompt and advisor changes in that same request.

Splitting it can fail outright: the advisor is a second model that the agent consults, and the API returns a 400 error if the two models don't form a valid pair after an update. For caution, test beforehand on a copy of the agent that has the new model, draft prompts, settings and advisor, and compare results, cost and latency.